**Looking up one registered identity provider by ID**

An administrator who knows the `fdis_...` ID of an external OIDC identity provider registered with their organization can read that one record through the Claude API. Such a record is called a federation issuer, and the operation that fetches it is Get Federation Issuer:

```
GET /v1/organizations/federation_issuers/{federation_issuer_id}
```

Authenticate with an `org:admin`-scoped OAuth access token, because this operation rejects Admin API keys.